**One bad entry, rest of the file still working**

A single faulty entry does not always disable a whole Claude Code settings file. Suppose one permission rule is malformed, or a hook is listed under an event name Claude Code doesn't know. Claude Code leaves out just those values and keeps applying the remainder of the file, so your other rules and keys continue to work while the skipped entry has no effect. At the start of an interactive session, this case is reported as a Settings Warning.